**Helping staff make sense of AI replies**

An office administrator at a landscaping firm notices that coworkers read Claude's replies in opposite ways. One accepts everything as written, while another dismisses every answer. She has been writing her own tip sheet on how to read the responses, but it stalls because she can't explain how they are produced.

The Claude Academy video "What happens when you talk to AI?" covers both needs. It breaks down the prediction process behind every AI output, prediction being how AI models like Claude work. It also explains how to better interpret the responses a person gets back. At 5 minutes long, it fits at the start of a staff meeting, or she can send the team the link: https://academy.claude.com/tutorials/what-happens-when-you-talk-to-ai.